During code review at a robotics club's parts-inventory project, someone notices a mismatch. The Go code that builds their Claude agent gives GitHub's server one label in one place and a different label, `"gh"`, further down where tools are listed.

In Claude Managed Agents these two places are linked by name. An MCP server, a URL-based service that provides tools, is wired in through two fields of `anthropic.BetaAgentNewParams` in the Go SDK. `MCPServers` declares the server's name and address. A `Tools` entry using `OfMCPToolset` points back to it, and its `MCPServerName` uses the same name:

```go
MCPServers: []anthropic.BetaManagedAgentsURLMCPServerParams{{
    Name: "github",
    URL:  "https://api.githubcopilot.com/mcp/",
}},
Tools: []anthropic.BetaAgentNewParamsToolUnion{
    {OfMCPToolset: &anthropic.BetaManagedAgentsMCPToolsetParams{
        MCPServerName: "github",
    }},
},
```

The fix is to change `"gh"` to `"github"` before the params go to `client.Beta.Agents.New`. Authentication appears in neither field; it goes in a vault attached to the session.